Students give a citation checker the URLs from their bibliographies, and the checker is supposed to have Claude open each page. Its developer enables the button whenever the Models API's overall flag `server_tools.supported` is `true` for the selected model.

That flag answers a different question. The `server_tools` capability covers two tools only, web search and code execution, and `server_tools.supported` is `true` as soon as the model accepts at least one of them. Other server tools fall outside it, including web fetch, the one this checker relies on, so the flag cannot confirm web fetch support.

The overall flag also doesn't reveal which of the two covered tools is accepted. If the checker later adds a search feature, it should read `server_tools.web_search.supported`; for running code, `server_tools.code_execution.supported`.